**Q: Where do I set instructions once so that all my Claude Cowork sessions follow them?**

Use **Global instructions**, the account-wide form of Cowork's standing instructions. They apply to every Cowork session, so preferences and background you enter there don't need repeating. To set them:

1. Open **Settings > Cowork** at claude.ai/settings/cowork.
2. Click **Edit** next to **Global instructions**.
3. Type your instructions and click **Save**.

You might write something like "Start every document with a three-sentence summary." If an instruction should apply to just one folder instead of all sessions, put it in a file named `CLAUDE.md` inside that folder.